The Portfolio Review in the sample `/pre-meeting` document of Anthropic's Claude for Financial Advisors plugin covers several things for the fictional Miller household. It reports QTD (quarter-to-date) and YTD (year-to-date) performance, net of fees and as the platform reports it, against a blended benchmark. A table compares target and actual allocation by asset class and shows the drift between them. Cash and flows follow, and then a summary of current positioning.